**`is_shared` field in Get Artifact Activity responses**

`is_shared` is a boolean on each row from the Claude API endpoint `GET /v1/organizations/analytics/artifacts`. It tells whether the artifacts in that row's bucket have ever been shared. For Claude Code and Cowork artifacts, sharing begins once anyone other than the creator may open the artifact. That covers access given to named members, to the whole organization, or to anyone with the link.